**I'm writing an error handler for Claude Tag credential calls. Can I assume that all the credential error codes come back as 400?**

Most do, but three don't. Credential errors in the Claude Tag API (beta, Claude Enterprise organizations only) come from requests that change a Bundle's credentials, and their statuses split like this:

| Status | Error codes |
| --- | --- |
| `409` | `credential_already_exists`, `credential_host_in_use` |
| `503` | `create_outcome_unknown` |
| `400` | The rest, such as `credential_auth_required` and `credential_read_only` |

Because one status can have several causes, read `error.details.error_code` when the response holds it. A handler that only inspects `400` responses would miss the two conflicts and the case where the API couldn't confirm that it added a credential.